**"Set benchmarks for the progress that matters to you"**

"Set benchmarks for the progress that matters to you" is a part of AI Fluency for Scientists (beta) on Claude Academy. It starts from the point that new models come out often and their public scores say little about your own work. It provides a repeatable way to measure whether AI is getting better at the tasks you care about, and to decide in advance what you will do when it is. Learners finish with their own benchmark.